**Need a full `resources/read` request example for MCP 2026-07-28. Where do the protocol version and client details go?**

They go in `params._meta`, next to the `uri` being read. This is a complete request for the Model Context Protocol (MCP) 2026-07-28 schema:

```json
{
  "jsonrpc": "2.0",
  "id": "read-resource-example",
  "method": "resources/read",
  "params": {
    "_meta": {
      "io.modelcontextprotocol/protocolVersion": "2026-07-28",
      "io.modelcontextprotocol/clientInfo": {
        "name": "ExampleClient",
        "version": "1.0.0"
      },
      "io.modelcontextprotocol/clientCapabilities": {}
    },
    "uri": "file:///project/src/main.rs"
  }
}
```

Three keys appear in `_meta`, each prefixed with `io.modelcontextprotocol/`. `protocolVersion` is set to `2026-07-28`, `clientInfo` holds the client's `name` and `version`, and `clientCapabilities` is an empty object in this example. The client sends the request to the server to read `file:///project/src/main.rs`.